Letting Claude register itself with your authorization server over a Claude Enterprise MCP tunnel has two consequences for the connector form. Claude needs a URL to register at, for example `https://auth.abc123.tunnel.anthropic.com/oauth/register`, and the requested scopes can't go beyond the ones it registers. Bringing a client that you registered works differently: the Owner supplies its client ID and leaves the registration URL empty. In **Tunnel OAuth configuration**, the field that this choice fills or empties is **Registration endpoint (optional)**.